Seven pieces of information are gathered when a matter is opened in the commercial-legal plugin of Anthropic's claude-for-legal repository. Two identify the parties: who is represented (an internal business unit, for in-house work) and who is on the other side, possibly several. Two classify the matter by type and confidentiality level. The rest are 2–5 sentences of key facts, playbook overrides such as "client requires 24-month LoL cap not 12", and slugs of connected matters. This is the intake interview of `/commercial-legal:matter-workspace new <slug>`.